**I heard Month End Closer is just one skill that does everything. Is that right?**

Not quite. The Month End Closer plugin in the Claude marketplace includes five skills plus a component that runs the close. The skills are accrual-schedule, which builds the period-end accrual schedule; audit-xls, which checks a spreadsheet for formula accuracy, errors and common mistakes; roll-forward, which builds a roll-forward schedule for a balance-sheet account; variance-commentary, which explains lines that moved over threshold; and xlsx-author, which writes a .xlsx file to disk. Alongside them is month-end-closer, which runs the month-end close for an entity and stages the close package for controller sign-off.